**Retiring a Claude Console Workspace while keeping its history**

When a use case ends but its historical data is still wanted, the Claude Console offers a way to retire the Workspace and retain that data. The step is irreversible, and every API key in the Workspace is archived along with it. It is unavailable for the default Workspace. The action is called archiving, and it is started from the ellipsis beside the Workspace on the Workspaces page, followed by a confirmation.